The required context for a Claude literature review map is the papers themselves or a consolidated notes file, such as a PDF of paper notes, attached to the conversation. The map is Claude's inline diagram of which papers agree and which disagree. Its quality depends on how much of each paper Claude can see. Including abstracts, claims and who is cited makes the map reflect what the papers actually say instead of a generic reading.